Redirect URI rules, lifetimes, token requests, client authentication, endpoints, and the definitions of terms are common ground for two Claude Platform OAuth features. One is Linked billing. The other, a Beta Service, also has values and rules of its own, and if one of them conflicts with the common rules, its own rule decides how its requests must be made. That second feature is signing in with Claude.